**I disabled our encryption key in the KMS ten minutes ago and some Claude requests are still going through. I assumed it was an instant kill switch. Is something broken?**

That is expected. With customer-managed encryption keys (CMEK), disabling the key in your key management service (KMS), or revoking Anthropic's access to it, can take up to 1 hour to apply. Requests in flight during that hour might still succeed. After that, requests fail.

Within about an hour of disabling your key, Anthropic can no longer decrypt the data that the key protects. Plan around that window instead of expecting an immediate cutoff. To reverse the change, re-enable the key or restore Anthropic's access.